For an AI assistant to be contacted by people and by other agents, it needs addresses that belong to it. An email address, a phone number, SMS and iMessage together form what one Claude marketplace listing calls the assistant's "own communication identity." The plugin that provides this identity, by the listing's own description, is Inkbox.